The GitHub repository anthropics/claude-desktop-buddy, published by Anthropic, is a reference implementation. Its CONTRIBUTING.md describes it as a worked example of one device that speaks the BLE (Bluetooth Low Energy) protocol documented in the repository's `REFERENCE.md`. That device is an ESP32 desk pet that shows permission prompts from Claude and lets the user approve or deny them. The same file states that the repository is not an actively maintained project.